**How to turn an agent loop into Claude Batch API requests (Python)**

The Batch API is an asynchronous queue for non-interactive work, and it requires independent, single-shot requests. A synchronous agent loop, in which each turn waits on the previous tool result, cannot be submitted as it stands. These steps follow the conversion of a claims-adjudication agent in the Claude Cookbook's cost-optimization guide (August 9, 2026).

1. Pre-fetch every record that the loop could have requested, and inline the results into one user message per claim.
2. Put the standard-investigation records first (claim, policy, customer history, fraud signals), followed by the supplementary ones.
3. Restate the system prompt's procedure as a reading order, because no retrieval tools remain to sequence the work.
4. State that the case file is complete, and ask for exactly one call to a terminal tool, meaning a tool that records the decision.
5. Attach only the terminal tools, and keep an explicit cache breakpoint on the shared system prompt.
6. Submit the requests with the Anthropic Python SDK. Each one has a `custom_id` and a `params` object of message parameters.

```python
batch = client.messages.batches.create(
    requests=[
        {
            "custom_id": c["id"],
            "params": {
                "model": SONNET,
                "max_tokens": 16_000,
                "thinking": {"type": "adaptive"},
                "output_config": {"effort": "medium"},
                "system": [
                    {
                        "type": "text",
                        "text": SYSTEM_PROMPT,
                        "cache_control": {"type": "ephemeral"},
                    }
                ],
                "tools": terminal_tools,
                "messages": [{"role": "user", "content": casefile(c)}],
            },
        }
        for c in EVAL_CLAIMS
    ]
)
```

`SONNET` is the Sonnet model ID, `EVAL_CLAIMS` is the list of claims, `terminal_tools` holds the decision tools, and `casefile(c)` builds the message from steps 1 to 4. Cache hits inside a batch are best-effort.